The first time-zone rule in the chain-seams guide of Anthropic's Small Business plugin tells Claude to establish the owner's zone once and remember it, asking the owner if it is not known. Claude must never infer the zone from the calendar's default setting. The guide's reason is that the default reflects the zone in which the account was created, not where the business is.